A restaurant owner updating a deck for investors has selected a shape with the keyboard and can see a strip of buttons floating above it, but he can't work out how to reach them without a mouse. That strip is the formatting toolbar in Claude Slides, the presentation template for Claude artifacts that is available on all plans. It floats over whatever is selected.

With a free-standing object selected, F6 takes him to its formatting toolbar. Inside the toolbar, the Left and Right arrow keys move between buttons, Home goes to the first, and End goes to the last. Return or Space uses the button he's on. When he's finished, Tab or Escape goes back to the object. The single-letter shortcuts for adding shapes, such as R for a rectangle, don't work while focus is on this toolbar.